A customer success rep has a contract coming up for renewal and isn't sure which documents to gather or what to prepare for the call. At OpusClip, according to Anthropic's case study, the answer is a Claude Code skill the revenue team built, a packaged process that carries its own instructions. A team member runs it with a slash command:

```
/renewal-analysis
```

Claude Code then shows a checklist of three uploads: the contract PDF, the admin dashboard screenshot, and the user export CSV. Minutes later, the team has a structured renewal brief with a health scorecard, a risk assessment, pricing options, and call prep scripts. The checklist tells the person what to supply, so the skill teaches the process while running it.